Looking over the variables for a keyless deploy job, a developer at a piano-lesson booking service notices there is a rule ID, an organization ID, a service account ID and a token file path, but nothing naming a workspace. His organization has several workspaces, so he wonders what is missing.

Nothing is missing if the rule is scoped properly. Workload Identity Federation lets a CI job running `ant apply` (CLI 1.30.0 or later) trade its GitHub identity token for access to the Claude API. When the federation rule is enabled for exactly one workspace, the exchange needs no workspace ID.

The workspace to choose is the one recorded in `claude-lock.json`, the lockfile from the first apply. `ant apply` refuses credentials that resolve to a different workspace or organization.